**Questions and answers: people and AI in Orange's manga translation**

Orange is a manga startup that uses Claude to translate Japanese manga into English. These answers draw on Anthropic's customer case study of the company.

**Why does manga translation need help from AI?**
The case study describes a massive translation bottleneck. Just 2% of Japanese manga is officially translated, even as anime's rising popularity increases demand. Translators must deal with cultural context, visuals, text and specialized expressions together, and that combination makes the job difficult and slow.

**How much of Claude's output does Orange adopt?**
Orange maintains an adoption rate of 50-75% for Claude-generated translations, according to the case study.

**Can the process cope with elements peculiar to manga?**
The case study reports that Orange successfully translates complex elements such as specialized expressions and onomatopoeia, meaning words that imitate sounds.

**What do the translators do?**
They are able to focus on the creative and nuanced aspects of localization. Manga artist Yajima described the division of labor: "While AI plays a role, professionals polish the dialogue and capture the characters' nuances."

**Is the artist satisfied with the result?**
Yajima said, "I'm comfortable with Orange's localization process," and praised the care that translators, typesetters and others put into staying true to the story's original intent and world-building. The artist was "genuinely happy with how the English versions turn out" and hoped that Orange's process would carry their manga into as many languages as possible.